**Did accuracy drop when tokens dropped?**

*Skeptic here. Token-saving tricks usually cost quality. Any measurements for programmatic tool calling on tool-heavy agents?*

Anthropic ran an internal evaluation on a production Claude model using a project-management agent benchmark with 75 tools. Enabling programmatic tool calling, where Claude calls tools from code in the code execution container, cut billed input tokens by roughly 38 percent, and task accuracy did not change. Production API traffic gives a second data point: requests whose `tools` array holds 10 to 49 tool definitions typically save 20 to 40 percent of tokens with the feature enabled. Your own result may differ, because savings depend on the shape of the workload.